Priya, a backend developer, has joined a small group that talks about a narrow technical topic in the Model Context Protocol (MCP) project. Two engineers from rival companies attend as well. She assumes that rules about what competitors may say to each other only matter at large, formal meetings, and that a casual group like hers is outside them.

Her assumption is wrong. The MCP Antitrust Policy, effective September 29, 2025, applies to MCP meetings, working groups and interest groups, and to any other project forum where competitors may be present. The size or formality of the gathering is not the test. Because Priya's group is a project forum and competitors attend it, she should follow the policy there just as she would in any other MCP meeting.